Diagnosing Claude Code's `API returned an empty or malformed response` error starts with its `Response:` clause, which shows which system answered. An HTML body, a missing Anthropic request id, or a named server such as `nginx` or `cloudflare` means something between Claude Code and the Claude API replied instead. If you route through an LLM gateway, send a direct request to test the route and repair the hop that returns the non-API response. On a network with a sign-in page, such as guest Wi-Fi, finish signing in through a browser and retry.